**The v2 MCP client** and MCP 2026-07-28 negotiation with direct HTTP servers became the default for Bedrock, Vertex, Foundry and telemetry-disabled installs in Claude Code 2.1.274. Other installs already used them. MCP is the Model Context Protocol. Users can opt out with either of these environment variables:

```bash
MCP_SDK_GENERATION=v1
MCP_PROTOCOL_NEGOTIATION=legacy
```